**Q: I cleared every setting on a channel via the Claude Tag API. Claude still answers there and the Bundle is still attached. Didn't the reset work?**

It probably did; both outcomes fit a successful reset. Clearing settings doesn't mean turning Claude off. After a reset in the Claude Tag API (beta, Claude Enterprise only), the channel inherits whether Claude is on, so an inherited "on" keeps Claude active. A Get Slack Channel call without `include_inherited` returns stored values only and shows inherited settings as `null`. Claude Tag Bundle attachments are separate from the settings you cleared, and removing the channel's own attachments takes one more step: detach each Bundle.